**Installing a desktop extension for Claude**

*Steps to install a desktop extension?*

A desktop extension is a connector that runs locally and gives Claude access to files and applications on your computer. It needs the Claude Desktop app rather than the web interface, so installation begins there:

1. Download and install the Claude Desktop app.
2. Open the app and go to Settings > Extensions.
3. Browse the available extensions and click Install on the one you want.
4. Complete any additional setup steps specific to that extension.

The fourth step varies, since any extra setup belongs to the individual extension. As with any connector, install only from trusted sources.